The Claude Code error `Artifacts need a claude.ai login`, shown when an artifact publish or read is refused, sometimes names a credential that takes precedence. Examples are the `ANTHROPIC_API_KEY` variable, an `apiKeyHelper` setting, and a Console key saved by a previous `/login`. In that case, remove the named credential in the way the message describes, and then run `/login` and select **Claude account with subscription**.